The skill-creator skill in Anthropic's claude-plugins-official repository sets two criteria for a good eval assertion, meaning a check applied to a test run's output. It should be objectively verifiable, and it should have a descriptive name that reads clearly in the benchmark viewer, so that someone glancing at the results understands at once what it checks. The skill also marks a limit: subjective skills, such as those for writing style or design quality, are better evaluated qualitatively. Its wording is "don't force assertions onto things that need human judgment."